To avoid duplicating files, a developer named Grace points her Claude Code plugin's manifest at a skills folder that sits one level above the plugin, writing the path as `../shared-skills`. The skills don't load, and she gets a message saying the path escapes the plugin directory.

Paths in a plugin manifest, the `plugin.json` file, are relative to the plugin root and start with `./`. When a path resolves outside the plugin root, Claude Code reports it in this form and drops it:

```text
<component> path escapes plugin directory
```

Grace moves the folder inside the plugin root and writes its path with a leading `./`, such as `./skills`. A path that stays inside the root but has nothing at it produces a different message, such as `skills path not found: <path>`.